**"It handled a medical photo, so CT slices next?"**

*Claude Opus 5.6 gave a sensible description of a general medical image I tested. My cofounder takes that as proof it can triage CT studies. Is the leap fair?*

No. Those are different categories. Claude can analyze general medical images, which explains your test result. Complex diagnostic scans, with CTs and MRIs as the standard examples, are not something it is designed to interpret, and that holds for Claude Opus 5.6 as for other Claude models.

Even for the images it can analyze, Claude's output shouldn't stand in for professional medical advice or diagnosis. Sensitive image analysis also calls for human oversight, so review and verify each interpretation.